At a large software company, the payments, onboarding and analytics teams each own a bot, and their managers worry about what they'll be responsible for if there is only one agent. Anthropic's article "Building agents: When to fold subagents into your main agent loop" describes a division of labor. Individual teams move their ownership from agents to skills and tools, and the agent retrieves domain reasoning from knowledge bases, skills, and MCP tools. One small central team keeps the system prompt and end-to-end quality. That central team vets new skills, tools, and evals before they ship. So the payments manager's team would now maintain payment skills and tools with their evals, submitting them to the central team for review.